Every hour, a script at a wedding-venue booking service copies its planning agent's conversations to a local disk. The developer wrote it because she assumed that the conversations would expire once a couple stopped replying.

The agent runs on Claude Managed Agents (beta), where that assumption doesn't hold. A session is a stateful resource, and its transcript persists until you delete it. Removing a finished wedding's transcript is a step that she has to take herself.

Managed Agents is also not eligible for ZDR (zero data retention). The single exception is self-hosted Managed Agents under Legacy ZDR. Both parts of that exception matter, so running workers in a `self_hosted` environment is not enough unless Legacy ZDR applies too.